A long-term substitute knows precisely what he wants tiered but has not yet learned much about individual students, so his request says nothing about their needs. The k12-lesson-differentiation skill, in Anthropic's anthropics/k12-teacher-skills repository, has a rule for this gap.

Two conditions must hold. No learner needs were mentioned, and the pre-generation question from R8, the skill's scope/defaults rule, was not asked because the scope was already specified. Claude is then told to add one sentence to its first response: "No specific learner needs were provided — I've applied UDL defaults (sentence supports and vocabulary across all tiers). Share any ELL levels, IEP goals, or specific student data and I'll adjust."

That line tells the substitute which supports were built in by default and what information he can send later to have the materials adjusted.